**Q: What can a household be measured against in the portfolio-rebalance-review drift report?**

The drift-analysis template in Anthropic's Claude for Financial Advisors plugin allows seven reference labels (IPS means investment policy statement):

- IPS dated [date]
- assigned model [name], as of [date]
- target bands the advisor supplied — no IPS on file
- advisor-selected illustrative model [name] — not a client IPS
- stated tolerance captured [date] by [the meeting-intelligence tool or CRM], quoted: "[as stated]"
- stated numeric tolerance captured [date]: "[as stated]"
- no stated reference on file

Every figure names its reference in exactly that form. The quoted tolerance from the meeting-intelligence tool or CRM is context only, and no within/outside result is computed from it.